SEP-1686, the Tasks proposal for the Model Context Protocol (MCP) created on 2025-10-20, reported a failure in deep research tools that were split into a `create` tool for starting a report job and a `get` tool for its status or result. The agent sometimes called `get` once, claimed to be "waiting", and ended its conversation turn. It could not resume until the user sent a new message. Expiration times became harder to set as well, since nobody could predict when the client would retrieve the result.